**Which Fable versions work under zero data retention? Just after the per-model rule.**

By default, none of the three. An organization on zero data retention (ZDR) receives `400 invalid_request_error` from Claude Fable 5.2, Claude Fable 5.1 and Claude Fable 5. Both Claude Fable 5.2 and Claude Fable 5.1 are Covered Models, which require 30-day data retention. For Claude Fable 5.1 there is a stated exception: ZDR is allowed only if Anthropic has expressly authorized it. Because the error comes from the organization's retention setting, swapping `claude-fable-5-2` for an older Fable id does not make it go away.